**Mid-rollback on self-hosted Claude Managed Agents, I'm getting an error that tells me to delete one of my `wag` credentials. I already saved its record. Should I do what it says?**

No. Leave the credential in place, and leave its vault too, even though the error says to delete the credential. This rule covers every `wag` credential whose API record you saved before rolling back. These are the vault credentials for workload authorization grants (WAG), the beta feature that has your server obtain an OAuth access token for each agent.

Deleting one also doesn't cut off access. When a `wag` credential or its vault is deleted or archived, running sessions call the MCP server with another credential or with none.